**How the Anthropic C# SDK reports and retries failed requests**

A call to the Claude API from C# can fail in two broad ways, and the Anthropic C# SDK gives each one its own exception. When the request reaches the API and an error response comes back, the SDK throws `AnthropicApiException`. When the SDK cannot connect to the API at all, it throws `AnthropicIOException`. Both types, along with the SDK's other exceptions, extend `AnthropicException`, so one catch clause on that base class covers the whole family.

Some failures are retried automatically. The default is up to two retries, which makes three attempts in all. The retried cases are:

- connection errors and timeouts
- 408 Request Timeout
- 409 Conflict
- 429 Too Many Requests
- 5xx server errors

The status code does not always have the final say. A response may carry an `x-should-retry` header whose value is `true` or `false`, and when it does, the SDK obeys that header in place of the status. A 500 response marked `false` is therefore not retried. The pause between attempts is as long as the `retry-after` header specifies; otherwise the SDK uses a short exponential backoff, meaning waits that grow from one attempt to the next.

The number of retries is controlled by the `MaxRetries` property. It can be set once for the client:

```csharp
using Anthropic;

AnthropicClient client = new() { MaxRetries = 3 };
```

A single call can also override it through `WithOptions`, which applies modified settings and leaves the original client untouched. Here `parameters` is a `MessageCreateParams` instance:

```csharp
var message = await client
    .WithOptions(options => options with { MaxRetries = 3 })
    .Messages.Create(parameters);
```